An agent that only studies a codebase needs less GitHub access than one that ships changes. In Claude Managed Agents (beta), the fine-grained Personal Access Token given as a `github_repository` resource's `authorization_token` should match the job. If the session merely has to clone the repo, grant `Contents: Read`. If the work involves pushing changes and creating pull requests, the token needs `Contents: Read and write`.